**Sent back but stripped: are those Claude thinking blocks billed?**

*I've always figured that anything in my request counts as input. If the Claude API throws away an old thinking block, I still pay for having sent it, right?*

No. A thinking block from an earlier turn that the Claude API strips or drops is not billed. Input charges apply only to the blocks that stay in the context, and those count at the length of the full thinking, not of its summary. Which earlier blocks stay is not the same everywhere: it depends on the model. Before estimating a multi-turn conversation, check which blocks your model keeps, and check again if you move the workload to another model.